# Who Wrote This Text? Framing and Review in Claude Code 2.1.277

A Claude Code session handles text from several authors: the user, workflow scripts, and subagents, the secondary agents whose results return to the main agent. Release 2.1.277 made several changes to how such text is labeled, cleaned or shown.

The first concerns text coming back from a subagent. Its result now arrives indented, beneath a header that identifies it as subagent output. The stated purpose is that text inside a subagent's result cannot pass as the session's own instructions.

Text going out to a subagent received similar treatment on Bedrock, Vertex and Foundry. When a workflow script computes a prompt for `agent()`, the subagent receives it framed as script-authored text, which keeps the safety classifier from reading it as the user. Those three providers also had their Bash sandbox instructions switched to the first-party wording, in which the sandbox is the boundary of what the task was given.

The user's own prompt can hold characters that nobody sees. Claude Code 2.1.277 removes invisible Unicode formatting and tag characters from a prompt, then displays the cleaned prompt for review before sending it.

A fourth change made a warning more specific. The permission prompt for a dangerous `rm` now names the command that was flagged and suggests a guard of this form:

```bash
${VAR:?}
```

The changelog gives the reason as letting headless runs recover.